Part 3 of `cold-start-interview`, the setup skill in Anthropic's product-legal plugin (claude-for-legal repository), covers marketing and claims in three questions. Claude asks who reviews marketing copy: product counsel or a separate marketing legal function. It asks whether comparative claims such as "faster than X" are allowed, discouraged or banned. It also asks for the substantiation standard, meaning whether claims need data before they ship or "we think so" is okay. The answers feed `/marketing-claims-review`, where the substantiation standard and comparative-claims posture drive how marketing copy is flagged.